**Pre-launch checklist: a research agent on Claude Managed Agents**

Use this list before the first session of an agent that combines repository skills, dynamic workflows and an advisor. The agent is the stored configuration made with `POST /v1/agents`, and each run is a session made with `POST /v1/sessions`.

1. **Skills are in the right place.** If skills come from a GitHub repository and are not uploaded, confirm that they sit in `.claude/skills` at the top level of the repository. They are discovered at the start of the session.

2. **Workflows are enabled on the agent.** Dynamic workflows let the agent run many agents in phases in the background. Check that the agent has this value:

   ```
   multiagent: {type: "multiagent_20261001", workflows: {type: "enabled"}}
   ```

3. **The system prompt names the trigger.** Find the line that tells the agent when to start a workflow run. For a research agent, an example is a request that draws on many sources.

4. **The advisor is nested correctly.** An advisor is something the session consults partway through a turn. Its entry, `advisor: {type: "enabled", model}`, belongs inside `multiagent`.

5. **The client knows the run events.** Make sure the event handler recognizes names matching `workflow_run.*`, because those events report on workflow runs.

6. **The agent is created once.** Keep `agents.create()` in a setup step, store the returned ID, and have every run call `sessions.create()` with it. Later changes that alter the agent create a new version, and running sessions keep the version they were pinned to.